**I thought the Admin API only got strict about adding and removing people. Why would storage or allowlist changes be handled the same way?**

Membership is one of three criteria. In a Claude Console organization, an Admin API request is a sensitive action when it can change who has access, weaken the organization's protections, or move its data. Replacing the IP allowlist and activating External Storage are therefore listed alongside invites.

Send these requests with an access token that has the `org:admin` scope. The token is short-lived, so a leaked one does limited harm. By default, no type of API key can perform them. One request differs on scope: `POST /v1/user_profiles/{user_profile_id}/providers/google/data_controls` needs `user:developer` or `workspace:developer` instead of `org:admin`.